**Keeping merchant and operator out of tool arguments**

In production, the hosted merchant agent never passes the merchant or the operator as an argument to a tool. Both come from the authenticated request instead, and they become the key for memory, the ledger and the executor by way of a `MerchantSessionContext` built for each connection. Access runs over HTTPS, using a credential registered in a Managed Agents vault. This guidance comes from the README of merchant-mcp-server in anthropics/commerce-agents, whose reference server acts for only one store and one operator.